`mcp_servers` and `skills` are two optional arrays in the configuration of a Claude Managed Agents agent, both passed to `agents.create()`. The first lists MCP server connections, which bring in standardized third-party capabilities such as GitHub or Asana. It allows up to 20 servers, and no two may share a name. The second supplies customized "best-practices" context that uses progressive disclosure, and it allows up to 500 skills.